`sessionTitle` sets the title of a Claude Code session. A SessionStart hook returns it inside `hookSpecificOutput`. The field applies for three values of `source`, the input field that tells the hook how the session started: `"startup"`, `"resume"`, and `"fork"`. The other two `source` values, `"clear"` and `"compact"`, are not among those it applies to. A plugin that supplies the title must already be installed when the session starts.

```json
{
  "hookSpecificOutput": {
    "hookEventName": "SessionStart",
    "sessionTitle": "auth-refactor"
  }
}
```